A cache read, or hit, in Claude prompt caching happens when a request retrieves prompt content stored earlier. Its price is a multiple of the base input price that depends on the model, so no single figure covers them all. Claude Fable 5.2, Mythos 5.2, Fable 5.1 and Mythos 5.1 use 0.025x. Claude Opus 5.6, Opus 5.5, Sonnet 5.6 and Sonnet 5.5 use 0.05x. All other models use 0.1x. A read carries the same duration as the write that preceded it.